**My custom model name includes "sonnet", but Claude Code doesn't recognize it. Which system prompt does it get?**

From Claude Code 2.1.330, it gets the shorter one. That release changed unrecognized model names containing "sonnet" or "haiku" to use the shorter system prompt, the same treatment that other unrecognized names receive. Having one of those words in the name no longer sets it apart.

If you want the full system prompt, set this environment variable:

```bash
CLAUDE_CODE_SIMPLE_SYSTEM_PROMPT=0
```

Its effect is broad: with the value `0`, every model is given the full system prompt, not only the ones with unrecognized names.